With a freshly compiled binary of her Model Context Protocol (MCP) server in hand, Aisha goes looking for an upload button on the official MCP Registry, expecting it to store the file and serve downloads to her users. She will not find that role there. The MCP Registry is a metadata catalog, not a package registry. Hosting, distributing, or executing MCP server code or binaries is out of scope for the Registry Working Group that runs it. What the registry holds is a description of the server in the `server.json` format, covering identity, packages, runtime configuration, and capabilities. Aisha therefore needs to keep the binary itself somewhere else and use the registry entry so that clients, sub-registries, and end users can discover the server.